The Snagajob plugin for Claude, which finds hourly jobs on Snagajob without the user leaving the chat, comes with two tools. Their names, as shown on the plugin's Claude marketplace listing, are:

```
get_job_details
search_jobs
```

These are the only tools that the listing names for the plugin.